**Changing one setting on an organization webhook without resending the rest**

To rename an organization-level webhook endpoint in the Claude API, or to alter any other single setting, send only that field. Fields left out of the JSON body keep their current values. A body of `{"name": "billing-alerts"}` therefore changes the label and nothing else. The call that does this is `POST /v1/organizations/webhooks/{webhook_endpoint_id}`, named Update Organization Webhook Endpoint. It is a beta operation that requires `anthropic-beta: webhooks-2026-10-07` and per-organization activation by Anthropic, and it is unavailable where HIPAA readiness is enabled.